**Q: Which placeholders can I use in an MCPB server's launch config, and where do they expand?**

The `server` block of an MCPB v0.4 manifest, which tells the host how to launch a bundled local MCP server, has three substitution variables. `${__dirname}` is the absolute path to the unpacked bundle directory. `${user_config.<key>}` is the value the user entered for that setting at install time. `${HOME}` is the user's home directory. Inside `server`, they work only in `mcp_config.args` and `mcp_config.env`, not in `command` or `entry_point`.

```json
"mcp_config": {
  "command": "node",
  "args": ["${__dirname}/server/index.js"],
  "env": { "API_KEY": "${user_config.apiKey}" }
}
```

Outside `server`, the `default` of a `user_config` setting also supports `${HOME}`.